A release engineer for the Anthropic Terraform provider would like to stop building for one platform and update a library at the same time. No resource or argument changes, so he expects the pull request to pass as housekeeping.

REVIEW.md in the anthropics/terraform-provider-anthropic repository has a class of breaking change for this, called "requirements rise". It lists the minimum Terraform version or plugin protocol (`terraform-registry-manifest.json`), the registry address, the platforms in the release build, and a dependency bump that changes behaviour on the wire.

Dropping the platform falls under the release build entry. The library update counts if it changes behaviour on the wire, so that is what the reviewer needs to check. The underlying test in REVIEW.md is the same as for schema changes: if an existing user is worse off, it counts.